**Which API the `mcp-tunnels-2026-06-22` beta value belongs to**

A Claude API request that carries `mcp-tunnels-2026-06-22` in its `anthropic-beta` header is meeting the requirement of a research preview, one that Anthropic may change without offering a deprecation period. That research preview is the Tunnels API. The header is mandatory there: a call that reveals a tunnel's connector token through `POST /v1/tunnels/{tunnel_id}/reveal_token`, for example, has to include it.